# Timeline of a Zoom Meeting SDK Bot Session

This timeline follows the five-stage flow in the Meeting SDK Bot (Linux) guide, part of the partner-built Zoom plugin for Claude in anthropics/knowledge-work-plugins.

**Before the meeting (stage 1, pre-join).** The bot calls the Zoom REST API for the meeting schedule: its number, password and start time. It also fetches a user's OBF token, the credential that lets the bot join "on behalf of" that user. The guide's automatic join-and-recording flow accepts either an OBF token or a ZAK token at this step.

**At the door (stage 2, join with retry).** An OBF join works only when the owner is present. The bot therefore tries again at a configurable interval until the owner arrives. A circuit breaker, meaning a cap on attempts, ends the loop after a set number of tries.

**Just after entry (stage 3, start raw recording).** The bot first calls `CanStartRawRecording()`, then `IMeetingRecordingController::StartRawRecording()`, and subscribes to raw audio and video.

**During the meeting (stage 4, process media streams).** Audio reaches the bot as PCM data through `IZoomSDKAudioRawDataDelegate`. Video reaches it as YUV420 frames through `IZoomSDKVideoRawDataDelegate`. The bot either writes the PCM and YUV data or forwards it to an AI pipeline.

**If the connection drops (stage 5, connection monitoring).** The bot detects the disconnection and retries with exponential backoff, a delay that grows with each attempt. It gives up after a set number of reconnection attempts.